Devon, a paralegal, is asked to gather paperwork before the legal team sits down tomorrow to set up its new AI governance tool. He wants to know what to pull from the shared drive.

Setup for the `ai-governance-legal` plugin in Anthropic's claude-for-legal repository starts with this command:

```
/ai-governance-legal:cold-start-interview
```

Its README advises having four things ready, if they exist: the AI or acceptable use policy, one prior impact assessment, the key vendor AI agreements, and a model inventory or approved tool list. After the interview, the plugin reads seed documents to learn the team's real positions and house style, which is why the papers matter. The list applies only to documents that exist, so if Devon's company has never written an impact assessment, he brings the items it does have.